**Q: data-consolidate has six join keys. I figured routings and operation actuals must add work center as a seventh. True?**

No, the count stays at six. In Claude for Manufacturing, routings and operation actuals are the two inputs from which the `quote-build` skill derives machine hours, and neither is keyed on a seventh identifier. A routing joins on part. An operation actuals row joins on production work order and part. Both of those are already among the six join keys of the data-consolidate skill.

Work center gets different handling. It is carried as a pair, the way a key is, but it is mapped rather than joined: the skill maps work centers to cells using a table in the `## Plant context` block.